# Phrasebook: plain-English requests from a landscaping business

In the Claude Small Business plugin, an owner can describe a job in ordinary words and Claude picks the skill, a set of task instructions, that fits. The plugin works on Pro, Max, Ultra, Team and Enterprise plans and is added in Claude on the web or the desktop app. Here are requests a landscaper might make and the skill suited to each.

*"Where does the business stand right now?"*
Skill: `business-pulse`. The answer is one page drawn from all connectors. It covers cash, sales trend, pipeline, the calendar for this week and the one thing that most needs the owner.

*"Turn these site photos and notes into a quote."*
Skill: `proposal-builder`. It accepts notes, photos or an RFP (request for proposal) and writes a priced proposal. Sending for signature waits for the owner's approval.

*"Explain this subcontractor agreement."*
Skill: `contract-review`. The owner receives a plain-English summary, a red-flag list and a redline with markup. No connector has to be set up, though Docusign and Gmail are options.

*"I need to hire a crew lead."*
Skill: `job-post-builder`. Along with the posting, it prepares a structured interview guide with a scoring rubric and a template for the offer letter. It also runs without connectors, with Docusign, Gmail and Google Drive optional.

*"Sort through the people who applied."*
Skill: `hiring-screener`. Applicants are ranked against the requirements of the job, replies are drafted and interviews are scheduled.

Typing `/` in the chat bar and selecting from the list is the other way to run a skill.